**Should I just enable 30-day retention to clear the `not_found_error` I get from Claude Mythos 5.1?**

Hold off until you've asked your Anthropic account team whether you have access to the model. On the Claude API, a 404 `not_found_error` from Claude Mythos 5.2, 5.1, or 5 has two possible causes. These are Covered Models, which require 30-day data retention unless your organization qualifies to use them with zero data retention, and the 404 is how they report an unmet retention requirement. The same 404 can also mean that you don't have access to the model.

Order matters because the retention setting is broad. In an organization with legacy zero data retention (Legacy ZDR), enabling 30-day retention for a workspace covers that workspace's requests to every model. Confirm access first, then turn on retention.